`agent.custom_tool_use` is the Claude Managed Agents stream event that reports a custom tool invocation, meaning a call to a tool declared on the agent with `type: "custom"`. The event gives the tool's name in `event.name` and its arguments in `event.input`. A third field, `evaluated_permission`, decides whether your client runs the tool. A TypeScript handler in the event loop looks like this:

```typescript
case "agent.custom_tool_use":
  console.log(`\nCustom tool call: ${event.name}`);
  console.log(`Input: ${JSON.stringify(event.input)}`);
  // evaluated_permission decides whether you run it
  break;
```